`temperature` and `top_p` could not be specified together on Claude Opus 4.1; a request to that model set one of the two parameters or the other. Anthropic stated this rule when it launched the model on August 5, 2025. The same announcement presented Claude Opus 4.1 as an incremental update to Claude Opus 4 that brought enhanced capabilities and performance improvements.